**URL handling in `virtual-agent/ios`**

In its integration model, the `virtual-agent/ios` skill of the partner-built Zoom plugin places URL behavior in navigation delegates. A Zoom Virtual Agent iOS app has three options there for where a link opens: in-app, in `SFSafariViewController`, or in the system browser. The skill, which is part of Anthropic's knowledge-work-plugins repository, states the step this way:

```
- Handle URL behavior in navigation delegates (`in-app`, `SFSafariViewController`, or system browser).
```